**Reading the URL layout of the Claude Managed Agents memory API**

The memory endpoints of Claude Managed Agents (beta) are arranged in two levels: memory stores, which hold persistent memory, and memories, the text documents inside them. The Python and TypeScript SDKs reach them under `client.beta.memory_stores.*` and set the `agent-memory-2026-07-22` beta header automatically.

```text
POST    /v1/memory_stores
GET     /v1/memory_stores/{memory_store_id}
POST    /v1/memory_stores/{memory_store_id}
DELETE  /v1/memory_stores/{memory_store_id}

GET     /v1/memory_stores/{memory_store_id}/memories
POST    /v1/memory_stores/{memory_store_id}/memories/{memory_id}
DELETE  /v1/memory_stores/{memory_store_id}/memories/{memory_id}
```

At the store level, a `POST` without an ID is CreateMemoryStore, and its fields are `name`, `description` and `metadata`. Once the ID is in the URL, the verb selects the operation: `GET` is GetMemoryStore, `POST` is UpdateMemoryStore and `DELETE` is DeleteMemoryStore.

One level down, `GET` on the collection is ListMemories. It can be restricted with `path_prefix` and `depth`, and each returned item is either a `Memory` or a `MemoryPrefix`.

Updates use `POST` here too. UpdateMemory addresses the document by its `mem_...` ID, not by its path, and the body may hold new `content`, a new `path`, or the two together. A rename is an update that supplies only the path:

```json
{"path": "<new path>"}
```

DeleteMemory uses the same URL with `DELETE` and may include `expected_content_sha256`, which is optional. Check the URL carefully in cleanup code: ending at `{memory_store_id}` deletes the store, while ending at `{memory_id}` deletes one document.